The lead of a small testing team wants a checklist his staff can follow before they tell an outside project about a flaw in its code. In "Preparing your security program for AI-accelerated offense", Anthropic gives six rules for vulnerability reports sent to others:

1. State the bug and its impact in plain language.
2. Walk through the code path.
3. Provide a working reproduction.
4. Include a proposed patch you would accept if you were the maintainer.
5. Disclose AI involvement upfront.
6. Defer to the maintainer's judgment.

Anthropic places all six under one condition: a report is sent only after a human has verified it and is willing to put their name on it. The article explains that the quality of a report determines whether anyone acts on it, which matters as maintainers face large volumes of low-quality automated submissions.